**Q: One of my custom agents in Claude Code needs a different prompt cache lifetime from the rest. Can I set that per agent?**

You can, through the agent's frontmatter, which is the settings block in the agent's definition. Claude Code 2.1.248 (August 27, 2026) added a field there called `experimental.cacheTtl`. It sets a prompt cache TTL (time to live) for that one agent, and it took two values at release: `"5m"` or `"1h"`.

One condition applies. The per-agent value is used when no subagent TTL setting is configured, so it acts as a fallback and not as an override. If you set `experimental.cacheTtl` to `"1h"` and see no effect, check whether a subagent TTL setting is already configured.